**Hardcoded plugin paths**

Hardcoding a plugin path is a mistake in Claude Code plugin commands, according to the examples in the plugin-dev plugin's command-development skill. A fixed absolute path breaks on different installations, whereas a path built on the `${CLAUDE_PLUGIN_ROOT}` environment variable works everywhere. Both forms below use the `@` file-reference syntax:

```markdown
# Wrong - breaks on different installations
@/home/user/.claude/plugins/my-plugin/config.json

# Correct - works everywhere
@${CLAUDE_PLUGIN_ROOT}/config.json
```